**Choosing how video and audio start in a Zoom Video SDK session**

Whether a Windows app enters a session with video on, connected to audio, or muted is decided by three booleans. Starting with video on is `localVideoOn`, in `ZoomVideoSDKVideoOption`. Connecting to audio is `connect` and starting muted is `mute`, both in `ZoomVideoSDKAudioOption`. According to the partner-built Zoom plugin's Windows reference in Anthropic's knowledge-work-plugins repository, these two structures are embedded in `ZoomVideoSDKSessionContext` as follows:

```cpp
ZoomVideoSDKVideoOption videoOption;
ZoomVideoSDKAudioOption audioOption;
```